Running the operations of a Model Context Protocol (MCP) working group is a commitment of 2 to 3 hours a week for the person leading it. In any MCP group, that person needs at least the project-wide Member status, sustained engagement with the group's scope, the ability to facilitate across organizations, and fairness in representing several perspectives. A group has one or more people in the role, titled Lead in a working group and Facilitator in an interest group.